**Is a pause worth its cost? A short analysis**

An administrator looking at a risk detection finding in Claude Managed Agents can apply the fix with the agent still active or can pause the agent first. The choice depends on what a pause gives, what it takes, and what comes back afterward.

*What a pause gives.* All of the agent's running sessions stop, and new sessions are blocked. This is the way to halt the agent before the fix exists.

*What a pause takes.* The sandboxes of all the agent's sessions end. That covers every session of the agent, not only the flagged one.

*What comes back.* After a resume, the agent can start new sessions again. A session that was stopped picks up when its next message arrives. The sandboxes are the exception: resuming doesn't bring them back.

An administrator who accepts that trade follows a fixed sequence. It begins on the page that lists the agent's findings, with a click on **Pause agent** and a confirmation. In the middle, the administrator applies the fix and updates the existing sessions. It ends with a click on **Resume**, confirmed with **Resume agent**.

Both ends of the sequence ask for confirmation. The first confirmation is the one to consider carefully, because the second reverses the stop and the block on new sessions but not the loss of the sandboxes.